**Validate External Key (Claude API)**

Validate External Key is the Claude API operation that validates an external key config against the customer's KMS (key management service). It uses the POST method, and its path is the config's own path followed by `/validate`:

```
POST /v1/organizations/external_keys/{external_key_id}/validate
```

The `{external_key_id}` segment identifies which config is validated. The operation is one of the six External Keys endpoints.